A doctoral candidate's calendar is packed with experiments for the next year, yet nothing on it asks whether the project is still heading somewhere worthwhile. Her thesis committee noticed.

The Decision Tree Planning phase (Skill 5) of the scientific-problem-selection workflow in Anthropic's Bio-Research plugin checks for this gap. Its checkpoint reads: "Have you planned for regular strategic evaluation, not just execution?" A schedule made only of bench work fails that test.

To pass it, she produces the phase's four deliverables: a visual decision tree, decision criteria at each branch, a schedule for Level 2 evaluations (part of the Level 1 / Level 2 rhythm this phase sets up), and a protocol for course correction. With those in hand she can show the committee when she will step back and what she will do if a branch closes.